A developer at a research lab, Tomasz, is experimenting with how long his self-hosted worker's hold on a job should last. He wants to ask for a particular duration and then see what the server granted. The Claude API's Record Heartbeat endpoint covers both sides. The optional query parameter `desired_ttl_seconds` is a number stating the TTL (time to live) he wants, in seconds, and the response field `ttl_seconds` reports the effective TTL applied to the lease.

```bash
curl "https://api.anthropic.com/v1/environments/$ENVIRONMENT_ID/work/$WORK_ID/heartbeat?desired_ttl_seconds=120" \
    -X POST \
    -H 'Content-Length: 0' \
    -H 'anthropic-version: 2026-10-21' \
    -H 'anthropic-beta: managed-agents-2026-04-01' \
    -H "Authorization: Bearer $ANTHROPIC_API_KEY"
```

The 120 is only an illustrative value. Tomasz should read `ttl_seconds` for the TTL in effect. Direct calls like this one are optional, since the pre-built environment worker in the SDKs and CLI calls the endpoint automatically.